Priya runs IT for a logistics company. New developers keep asking her in chat which plugin catalogs they may use in Claude Code and how to add them, and she answers by pasting setup steps each time.

Managed settings, the policy that every machine in an organization reads, can replace those messages. A marketplace is a catalog of plugins that Claude Code installs from. Most organizations allow two of them, the official one (`anthropics/claude-plugins-official` on GitHub) and their own, and register both so that every machine has them. Priya allows both sources in `strictKnownMarketplaces` and registers them with `extraKnownMarketplaces`:

```json
{
  "strictKnownMarketplaces": [
    { "source": "github", "repo": "anthropics/claude-plugins-official" },
    { "source": "github", "repo": "your-org/your-marketplace" }
  ],
  "extraKnownMarketplaces": {
    "claude-plugins-official": {
      "source": { "source": "github", "repo": "anthropics/claude-plugins-official" }
    },
    "your-marketplace": {
      "source": { "source": "github", "repo": "your-org/your-marketplace" }
    }
  }
}
```

An allowlist without a `{ "source": "skills-dir" }` entry, like this one, stops plugins kept in skills directories from loading, so she adds that entry if her developers use them.